**Auto mode in Claude Code**

Auto mode is the Claude Code mode that lets commands run without the user approving each one. New terminal sessions and new VS Code sessions start in it, so nothing has to be turned on. Running without individual approvals doesn't mean that everything goes through: auto mode already blocks dramatic actions, for example a production deploy or a force push over someone's work.